`AnthropicReadOnlyAccess`, like `AnthropicFullAccess` and `AnthropicLimitedAccess`, is an AWS managed policy that already grants the two AWS STS actions Claude Platform on AWS requires of every caller: `sts:GetWebIdentityToken` and `sts:TagGetWebIdentityToken`. A principal with any one of these three attached needs no added STS statement, and neither does a principal with administrator access. A custom policy gets no such coverage and has to list both actions itself.